Lena builds a live captions-style display for Claude's answers and starts writing her own filter to pick the words out of everything a streamed reply sends. She also plans to treat each incoming piece as a set of whole words.

The filter is unnecessary in the Anthropic Python SDK. A streamed Messages API reply is a series of events, many of which only describe the reply, and `stream.text_stream` reads all of them and hands her code just the text:

```python
with client.messages.stream(...) as stream:
    for text in stream.text_stream:
        print(text, end="", flush=True)
```

The `...` stands for the `model`, `max_tokens` and `messages` arguments, and `client` is an `anthropic.Anthropic()` client.

Her second plan needs changing. Text arrives in `content_block_delta` events, and the text in one such event can stop partway through a word, so a piece is not guaranteed to end on a word boundary.